**Q: When sorting exit tickets from a `k12-lesson-plan-creation` lesson, would 17 + 24 = ? and 24 + 17 = ? land in different piles?**

No, they share one bucket. The skill's output contract, in Anthropic's repository anthropics/k12-teacher-skills, requires the exit-ticket sort buckets to partition the answers: each example response fits exactly one bucket, and equivalent forms of one answer sit together. Two related rules cover other parts of the package. Scripts and worked examples are final say-aloud text, with every step decided before it lands on the page, exactly what the teacher says. An answer space mirrors its ask, so its rows match the count requested and every space sits under a prompt naming what goes in it.